A federation rule in the Claude API (the beta `BetaFederationRule` object, which binds an external OIDC identity to Anthropic) mints OAuth access tokens that are each scoped to a single workspace. That workspace must be one where the rule is enabled. If the rule is enabled for more than one workspace, the caller chooses among them at exchange time.